**Q: Surely in a Haiku-to-Opus pipeline, any "this isn't in the document" warning vanishes before the final answer?**

It survived in the sample run of the Claude Cookbook recipe "Using Haiku as a sub-agent" (published March 13, 2024). The Claude Haiku 5.5 sub-agent that extracted Apple's Q1 FY2023 statement wrote "Not reported in this document" under key contributors to changes in net sales. Its reason was that the statements lacked management discussion and analysis (MD&A), the commentary in which management explains its results.

Claude Opus 5.5 passed that gap along to the reader. Its final answer included an "Important caveat" saying that management's explanations were not included, so the contributors it listed were derived from the reported category and segment figures and not from management's stated reasons.